**Q: First time packaging a Claude Code plugin! Where do I say who wrote it, what it does and how it's licensed? Does any of that get checked?**

All of it goes in the manifest, `.claude-plugin/plugin.json`. Use `description` for a brief account of what the plugin provides and `keywords` for an array of discovery tags. The `author` object must include `name`, while `email` and `url` are optional. Give `license` an SPDX identifier, for example `MIT` or `Apache-2.0`.

The two links are treated differently. `homepage` points to documentation and has to parse as a URL, whereas `repository`, the source repository URL, isn't validated.

```json
{
  "name": "deploy-tools",
  "description": "Deployment commands and a review agent",
  "author": { "name": "Example Team", "email": "dev@example.com" },
  "homepage": "https://example.com/docs/deploy-tools",
  "repository": "https://github.com/example/deploy-tools",
  "license": "MIT",
  "keywords": ["deployment", "ci"]
}
```